**Switching our MCP tunnel from the manual install to programmatic access. Do I need to rewrite `mcp-proxy.yaml`?**

Hardly at all. The Docker Compose reference configs for MCP tunnels on Claude Platform (research preview) differ by one line: the programmatic-access example adds `shutdown_timeout: 30s`. Everything else in `config/mcp-proxy.yaml` is shared:

```yaml
listen_addr: ":8080"
log_level: info
shutdown_timeout: 30s   # programmatic-access example only
tunnel_domain: abcd1234.tunnel.anthropic.com
tls:
  cert_file: /data/tls.crt
  key_file: /data/tls.key
routes:
  echo: http://hello-mcp:9000
```

Both paths listen on `:8080`, log at `info`, and read the server certificate and key from `/data/tls.crt` and `/data/tls.key`. Set the required `tunnel_domain` to your own tunnel's domain, and replace the sample `echo` route with your servers.